**How do I tell what kind of artifact I'm looking at, like code versus something else, from the compliance metadata? And can I count on that info always being there?**

Check the `artifact_type` field in the response of the Claude API endpoint `GET /v1/compliance/apps/artifacts/{artifact_version_id}`. It carries a MIME-like type string for the artifact, for example `application/vnd.ant.code`. You can't rely on it always having a value, because the field is typed as a string or null. Code that branches on artifact type should include a path for `null` so that a version with no type doesn't break your parser or get misfiled.